When retention falls, the metric alone gives no cause, but interviews might reveal that a confusing onboarding change is behind it. That illustrative case shows qualitative data explaining a quantitative anomaly. The reverse also applies: usage data can rank interview themes, since a theme matters more when the numbers show it affecting many users. Both moves are integration strategies recommended by the synthesize-research skill in the product-management plugin from Anthropic's knowledge-work-plugins repository.